**I use structured outputs with `output_format`, and my schemas mark optional fields `nullable`. Will that carry over to Claude Opus 5.6?**

Both parts need edits. If you use structured outputs or strict tools and come from Claude Opus 5.5, 5, 4.8, 4.7, 4.6, 4.5, or 4.1, Claude Sonnet 5.5, or Claude Sonnet 5, strip nonstandard keywords such as `nullable` from output schemas and strict tools. Also add handling for output that fails your schema.

From Claude Opus 4.5 or 4.1, replace `output_format` with `output_config.format` too. The SDK spellings are `output_config.format_` in Ruby, `outputConfig.format` in Java and PHP, and `OutputConfig.Format` in C# and Go.